**Our team keeps the system prompt and tool list in a constants file and pastes them into every request. Does that habit carry over to Claude Managed Agents?**

Not in that form. Claude Managed Agents keeps that configuration in an Agent object that is persisted and versioned. It holds the agent's capabilities and persona: the model, the system prompt, tools, MCP servers and skills. You create it with:

```
POST /v1/agents
```

Sessions then point at the agent by its ID. Creating the agent is a prerequisite, so no session can start until the object exists. Your constants file can supply the values when you create the agent, and afterwards the thing your code passes around is the agent ID. A session can still override `model`, `system` or `tools`, but only for itself.